The variance-analysis skill in Anthropic's finance plugin (knowledge-work-plugins repository) assigns different jobs to two common comparisons. Actual vs Budget suits annual performance measurement, compensation decisions and board reporting; the budget is set at the beginning of the year and is typically not changed. Actual vs Forecast suits operational management and identifying emerging issues; the forecast is updated periodically, monthly or quarterly, to reflect current expectations.